`low` effort is the starting level on Claude Sonnet 5.6 for Messages API code that previously ran without thinking. Effort is the request parameter that controls how much the model thinks, and in Python the level is set with `output_config={"effort": "low"}`. At `low`, Claude Sonnet 5.6 thinks less, can skip thinking on simpler requests, and checks its work less.